Harvey is a legal AI platform that runs on Claude and is listed on the Claude Marketplace, where organizations can request to buy it. Its listing carries the label "Legal AI platform | Powered by Claude" and pitches the product with a single line: "Research, draft, and review legal work faster, with agents built for lawyers." That wording is the provider's own description of Harvey, since providers on the Claude Marketplace are responsible for their product descriptions.